**How the Activity Feed describes a Claude Tag domain entry**

The Claude Tag API is in beta and available only to Claude Enterprise organizations. While the Compliance API is on for an organization, changes to Claude Tag are recorded as events in the Activity Feed. Event names use their own vocabulary: a "proxy profile" is a Claude Tag Bundle, and a "proxy rule" is either a domain entry or the hosts and paths that get a Bundle credential.

Two events carry the contents of a domain entry. `ccr_agent_proxy_rule_created` is recorded when an entry is added, and `ccr_agent_proxy_rule_updated` when an entry changes. Both are snapshots of the result: they show the entry in the state it has once the change is done.

Three fields in the snapshot describe what the entry matches. The `hosts` field gives the entry's hosts. The `ports` field gives its ports, and the `methods` field gives its methods. An empty `ports` or `methods` value has a specific meaning: the entry matches every port or every method. It does not mean that the entry matches none.

A fourth field, `action`, says what kind of entry it is. An allow entry is reported as `allow`, a block entry as `deny`, and an entry that requires approval as `require_approval`. Someone searching the feed for block entries therefore looks for the value `deny`.

One condition changes how these fields read. If the organization uses a customer-managed encryption key, or couldn't be checked for one, the events keep their IDs but fields such as `hosts` and `methods` are empty whatever the change was. In that case an empty `methods` field is not evidence that the entry matches all methods.